**Which approvals GitHub actually counts**

An open-source maintainer has a GitHub branch rule that requires one approval. He sees two puzzling cases: one pull request satisfied the rule with no colleague's review, and another stayed at zero approvals although someone had commented `@claude approve`.

Both follow from how GitHub's required approvals work with Claude Approvals. GitHub can count Claude's approving review as one approval, so that review can meet a branch rule that requires one approval. GitHub doesn't count an `@claude approve` comment. It also doesn't count an author who fills a seat, an approval slot in the Approvals policy file.

If he doesn't want Claude's review to supply that single approval, he can set `claude: comments` in the rule's `verdict`, and Approvals then doesn't post Claude's approval.